**Q: New to RAG here. How do I check whether my search step is leaving out documents that Claude needs in order to answer?**

Measure Recall. The Claude Cookbook's guide to retrieval augmented generation (RAG) defines Recall as the completeness of retrieval: of all the correct chunks that exist for a question, the share that you managed to retrieve. The formula is |Retrieved ∩ Correct| / |Correct|.

Say a question has two correct chunks and your search returns only one of them. Recall for that question is 0.5, however many other chunks came back. Low Recall suggests that important chunks are being missed, while high Recall indicates comprehensive coverage of the necessary information. The guide treats Recall as crucial because it shows whether the LLM writing the answer has access to everything it needs.